**`claude_survey_deleted`**

`claude_survey_deleted` is a Claude compliance activity, listed by `GET /v1/compliance/activities`, recording that an organization admin permanently deleted a closed in-app survey together with every response collected for it. It carries `survey_id`, the tagged ID of the deleted survey (for example "srvy_01HX..."), and `response_count`, the number of submitted responses that were deleted with the survey.